**Finding which skill won a skill-creator comparison, and why**

Someone reading results from the skill-creator plugin (anthropics/claude-plugins-official) may need to connect a winning label such as "A" to an actual skill path. The post-hoc analyzer's file, `analysis.json`, records the label in `winner`, the two skill paths in `winner_skill` and `loser_skill`, and a short account of the comparator's choice in `comparator_reasoning`:

```json
"winner": "A",
"winner_skill": "path/to/winner/skill",
"loser_skill": "path/to/loser/skill",
"comparator_reasoning": "Brief summary of why comparator chose winner"
```

All four fields are nested inside the object named `comparison_summary`.